**I reuse one function to build `content` for all my tool results. Does it need a special branch for async ones?**

Only for `tool_reference` blocks. With async tools on Claude's Messages API, a running result (`status: "running"`) and a late result (a later `tool_result` for the same call) follow the same `content` rules as any `tool_result` block. The single difference is that neither kind can contain `tool_reference` blocks.

So add a check before you answer a call. If the tool will return `tool_reference` blocks, don't send a running result for that call. Let the tool finish, then send the blocks in one final result that is the call's first result. Since you choose per call whether to answer asynchronously, the tool's definition doesn't change.